Twelve car brands pass through a repair chain's workshops, and the developer of its diagnostic assistant planned a separate set of saved notes for each brand, all loaded into every conversation.

That plan exceeds a limit. In Claude Managed Agents, a memory store (beta) is a collection of text documents that persists across sessions, and a session supports at most 8 of them, all attached in `resources` at creation.

The reason to split memory into several stores is that parts of it have different owners or access rules. The brand notes share an owner and an access rule, so they can live in one store, addressed by paths such as `/brand-a/brakes.md`; a store holds up to 10,000 memories of up to 100 kB each. A second store is justified for a workshop's own repair log, which the agent writes to while the brand reference stays `read_only`.